**Forum answer: "We run Claude Sonnet 4.6 on Microsoft Foundry. Can we summarize long chats on demand?"**

It depends on which Microsoft Foundry you have. On-demand compaction is a beta feature of the Messages API: you send the conversation with `"compaction": {"type": "summarize"}`, and Claude answers with one signed `compaction` block holding a summary instead of a reply. Foundry comes in two offerings, and each has its own model list for this feature, so find out first whether your deployment is Microsoft Foundry (hosted on Anthropic) or Microsoft Foundry (hosted on Azure). Azure hosting has the shorter list.

For your model the difference is decisive. Claude Sonnet 4.6 appears for on-demand compaction only under the Anthropic-hosted offering. If you are Azure-hosted and want to stay with Sonnet, the listed versions are Claude Sonnet 5.6, Claude Sonnet 5.5 and Claude Sonnet 5.

Picking one of those three also keeps your options open. The Azure-hosted list has seven models, and all seven are among the 17 listed for Microsoft Foundry (hosted on Anthropic), Claude Models on Google Cloud (Anthropic managed) and Claude Models on Google Cloud (Google managed). A model that qualifies on Azure hosting therefore still qualifies if you later move to any of those three. The reverse does not hold, as Claude Sonnet 4.6 shows.

Once the model and the hosting line up, send the beta header `compact-2026-09-04`, which the feature requires. It goes on the request that asks for the summary and on each later request that carries the signed block.